**The Windows rule for `.ps1` scripts in claude-for-msft-365-install**

The `verify` skill of Anthropic's claude-for-msft-365-install plugin instructs Claude: "Never claim the `.ps1` scripts work without running them on Windows." macOS has no PowerShell, so a `.ps1` change checked only there counts as unverified. The scripts are to be run on a real Windows host against Windows PowerShell 5.1. A parse check always comes before the behavioural checks, because a file can be fine on macOS and still fail to parse on Windows.